Priya maintains a flight-status widget built as an MCP App, an interface that Claude renders in a sandboxed iframe inside the conversation. To match light and dark mode, she wrote JavaScript that loops over each element and sets its colors by hand, and it breaks whenever she adds markup.

Plain CSS can do this job. Claude hands the widget a `hostContext` object whose `styles.variables` field holds CSS custom properties such as `--color-text-primary` and `--font-sans`. In TypeScript, the `applyHostStyleVariables` helper from `@modelcontextprotocol/ext-apps` writes each of them onto `:root`. From then on, any stylesheet rule reads them with `var(--name)`:

```ts
await app.connect();
const ctx = app.getHostContext();
if (ctx?.styles?.variables) applyHostStyleVariables(ctx.styles.variables);
```

```css
body {
  color: var(--color-text-primary, light-dark(#141413, #faf9f5));
}
```

The value after the comma is a fallback for rendering outside a host. Priya also calls the helper from a `hostcontextchanged` listener, registered before `connect()`, so later updates reach the page.